**We're building a small internal admin tool, and I want yes and no buttons for connector requests. What should each button call in the Anthropic TypeScript SDK?**

Wire them to `approve` and `deny` on `client.beta.organization.connectorRequests`, a beta resource of the Anthropic TypeScript SDK. Each method takes the directory connector ID, which is how a connector request is identified:

```ts
client.beta.organization.connectorRequests.approve(directoryConnectorID, { ...params })
client.beta.organization.connectorRequests.deny(directoryConnectorID, { ...params })
```

The yes button's call sends POST /v1/organizations/connector_requests/{directory_connector_id}/approve, and the no button's call sends POST /v1/organizations/connector_requests/{directory_connector_id}/deny. Either way, the method returns a `BetaConnectorRequest`.